# How an MCP server gets into Claude's connector directory

A directory connector is an MCP server that Anthropic has reviewed and listed in its own directory. A custom connector is one that a user or an organization Owner adds to Claude by entering its URL. The two kinds share the same MCP infrastructure, transport and authentication, but only a directory listing makes a connector discoverable inside Claude.

Three catalogs are easy to confuse:

- The Anthropic Directory of connectors.
- The open MCP Registry at `registry.modelcontextprotocol.io`.
- The `modelcontextprotocol/servers` repository on GitHub.

The first is independent of the other two. An entry in the MCP Registry or in the GitHub repository does not carry over, and publishing a server to either place doesn't surface it in Claude. The route into Claude products is Anthropic's directory submission form, through which the developer submits the server.

Approval brings the developer a slug, which can't change afterward. Once the connector is published, it has a permanent listing URL built from that slug:

```text
https://claude.ai/directory/connectors/SLUG
```

Every directory entry is also automatically eligible for Suggested Connectors, in which Claude can recommend the connector in-chat when it's relevant to the user's task. Custom connectors are never suggested.

A vendor with enterprise or multi-tenant customers might expect to need several listings. One listing can still serve customers who need elevated permissions or a server URL of their own. The vendor can pair the listing with a separate URL that those customers add as a custom connector, or, when the URL varies by tenant, submit a single listing with a URL pattern. Each arrangement has costs. Claude can mark the custom connector's open MCP Apps **Unverified**. A URL-pattern listing can be published only once it has the **Verified** label, it limits the authentication options, and Claude doesn't transfer files for it.